**What does a single project tag value look like in JSON?**

*Does listing a tag key's values in the Claude Admin API just give me an array of plain strings?*

Each item in `data` is an object, with the text itself in its `value` field. An example `200` response from List Project Tag Values (`GET /v1/organizations/apps/project_tag_keys/{project_tag_key_id}/values`):

```json
{
  "data": [
    {
      "archived_at": "2019-12-27T18:11:19.117Z",
      "created_at": "2019-12-27T18:11:19.117Z",
      "project_tag_key_id": "project_tag_key_id",
      "type": "project_tag_value",
      "value": "value"
    }
  ],
  "next_page": "next_page"
}
```

The example item has five fields: `archived_at`, `created_at`, `project_tag_key_id`, `type` and `value`, with `type` set to `"project_tag_value"`. The project tags Admin API is in beta for eligible Claude Enterprise organizations.